A test suite for a genealogy research chatbot asserts that any reply from the backup model must include a record of the handoff. The assertion fails on some turns: the backup answered, but nothing shows a first model declining.

The chatbot uses server-side fallback, the Claude API beta (header `server-side-fallback-2026-07-01`) that retries refused requests on another model. The test was looking for a `fallback` block, which gives the category of a refusal. The explanation is sticky routing, which can send a turn straight to the fallback model. On such a turn no model declines, so the response carries no `fallback` block.

The turn is still identifiable by its `fallback_message` entry, found by reading `usage.iterations`, the list of models that ran. The developer rewrites the test to check for that entry.